A technical writer named Tomasz is preparing onboarding notes for engineers who will add Zoom meetings to an Unreal Engine training simulator. He needs to tell them what reading material exists, and he expects the API reference to be split into many pages.

The Meeting SDK Unreal Guide in the partner-built Zoom plugin for Claude answers this in its validation snapshot. According to the guide, documentation coverage for the Zoom Meeting SDK Unreal Engine wrapper includes five items: get-started, integrate, PKCE auth, error codes and a reference landing page. The guide also records that the captured API reference is a single consolidated wrapper reference page.

Tomasz can therefore list those five documentation areas in his notes. For method lookups, he can describe the captured reference as one consolidated page for the wrapper instead of the many pages he expected.